**The anthropic-java-aws module and its 0.3.0 release**

Anthropic's Java SDK is developed in the repository `anthropics/anthropic-sdk-java`. One part of that repository is a module named `anthropic-java-aws`. The module keeps a changelog of its own, a dated list of releases and what each one changed, and the entries in it carry the module's own version numbers, such as 0.2.0 and 0.3.0. When a Java developer mentions "0.3.0" while discussing AWS support, the number refers to a release of `anthropic-java-aws`.

Version 0.3.0 of the module was released on 2026-05-11 and listed two features. Each entry begins with a short label for the area that it touched:

- **aws:** the release added an AWS client for Claude Platform on AWS.
- **client:** the release improved logging.

The first entry is the one that matters to a Java team planning to use Claude Platform on AWS, because 0.3.0 is the version in which the module gained a client for that platform. The second entry is brief. It recorded that client logging was improved, without itemizing the individual changes.

The two features share a version and a date. A project that moved to `anthropic-java-aws` 0.3.0 to get the Claude Platform on AWS client picked up the logging improvement in the same release.